**Two ways to say where a browser action lands**

The browser toolset of the Claude platform's beta Messages API can point at a spot on a page by position or by element. Pointing by position uses a viewport coordinate, marked `type: "coordinate"` and defined as `BetaBrowserCoordinateTarget`. Pointing by element uses a reference, marked `type: "ref"` and defined as `BetaBrowserRefTarget`.

```json
{"type": "ref", "ref": "ref_7"}
```

The type that allows either form is `BetaBrowserClickTarget`.